Effort is the parameter that determines how many tokens Claude puts into a response. Claude Platform on AWS offers it in the Messages API and in Managed Agents with one shared model list: Claude Fable 5.2, Claude Fable 5.1, Claude Fable 5, Claude Opus 5.6, Claude Opus 5.5, Claude Opus 5, Claude Opus 4.8, Claude Opus 4.7, Claude Opus 4.6, Claude Opus 4.5, Claude Sonnet 5.6, Claude Sonnet 5.5, Claude Sonnet 5, Claude Sonnet 4.6 and Claude Haiku 5.5. The list contains no Claude Mythos model.